**Retrieval for long documents and precise lookups**

Large documents, and tasks where finding exactly the right information is crucial, are the two cases in which the Claude Cookbook's summarization guide says one particular RAG (retrieval-augmented generation) method stands out. Each document gets a summary, a model rates those summaries for relevance to the question, and an optional reranking pass refines the top results before the material is given to a language model. The name of this method is Summary Indexed Documents.